Priya maintains a command-line tool for deploying static sites, and she has built a Claude Code plugin that goes with it. Few of her users know the plugin exists, so she has been pasting a note about it into release announcements and hoping people read them.

Claude Code gives CLI and SDK maintainers a direct route. When her tool detects that it is running inside Claude Code, it can write a single line, the `<claude-code-hint />` tag, to stderr. Claude Code then offers the user a one-time prompt to install the plugin.

The mechanism has one entry requirement. Her plugin must be listed in `claude-plugins-official` or in another marketplace that carries one of Anthropic's official marketplace names. The community marketplace, `claude-community`, does not count, so a plugin listed only there cannot be recommended this way.